When a plugin marketplace declared in a repository's `.claude/settings.json` or `.claude/settings.local.json` fails to appear in Claude Code and nothing explains why, check whether the folder is trusted. Claude Code silently skips such entries in a folder whose workspace trust dialog hasn't been accepted, and a `-p` run there gets the same treatment. Accepting the dialog makes the entries count. This trust gate covers the repository's copies of `extraKnownMarketplaces`, a key that can also go in user settings or managed settings.